Tour logistics for a touring theater company run through a Claude-based agent that calls a venue database. The developer adds an instruction to reuse venue details it has already fetched, and she plans to judge the edit by next run's total cost.

The total alone cannot settle it. Every candidate in an eval-driven cost-reduction search carries a predicted mechanism, a statement of how the saving will happen, and the mechanism gate checks that the measurements show it. A prediction such as "this edit removes duplicate lookups" must appear as fewer tool calls, not only as a lower bill.

She registers that prediction before running, then counts tool calls under the old and new prompts on her eval. Fewer calls satisfy this gate, and the quality-band and cost-margin gates must pass too. A cheaper run with unchanged call counts is rejected.